# Decision guide: which model should extract contracts in Contract Reasoning?

Contract Reasoning, the contracts skill of Anthropic's Claude for Healthcare plugin, lets you set the model for its reading passes with `--model` on the sweep, the step that extracts findings from every document. Its README gives a default: use the strongest model you have for extraction. The figures below are the authors' own, reported under the labels opus, fable and sonnet, with timings taken on a single 18-core laptop at concurrency 32. Compare the timings with each other and don't expect the same seconds elsewhere.

**If opus is available:** it found 100% of facts in the paraphrase recall test (facts in disguised wording), resolved 91% of amendment chains in family mode (one call per amendment family), swept 500 documents in 389 seconds and left 0.2% needing rescue.

**If fable is available:** it scored 98% on recall and 93% on chains, took 463 seconds, and also left 0.2% for rescue.

**If you are considering sonnet:** it measured 84% recall and 87% chain resolution, with a 565-second sweep and 9% of documents passed to rescue. Reader agents brought recall up to a measured 96%, and the cost was about four times the wall-clock time.

**Why strength matters:** the authors conclude that paraphrase recall is a matter of capability. Small models read past disguised vocabulary, and nothing downstream can recover a fact that was never extracted.

**What doesn't depend on the choice:** the citation gate is the same for every model. A quote that isn't in the document is refused, whatever wrote it.